**Q: My new skill for Anthropic's Small Business plugin will write replies that go out under the owner's name. How do I get them to sound like the owner and not like a template?**

Use the plugin's shared voice profile. The skill authoring reference requires that any built skill drafting in the owner's name, whether an email, post, reply or letter, read that profile first in its draft step. From a `SKILL.md`, the reference to it is written as the two-levels-up path to `shared/voice-profile.md`.

A second step is also required: add the new skill to the reader table in that file. The purpose is that a correction the owner makes once holds everywhere.